Each morning, Aiko skims her startup's open pull requests and labels them low, medium or high risk by hand. She wants a model to answer that question, and she needs to know where the question gets stored.

In Claude Approvals (public beta, for organizations on Team and Enterprise plans), that is a custom classifier: a question about a pull request that a Claude model answers and an approval rule can read. It is a folder in the repository, `.claude/classifiers/<name>/`, on the default branch. Inside, a file named `def.yml` defines it. The `prompt` key holds the question for the model, and `outputs` holds the answers the model can pick:

```yaml
# .claude/classifiers/change_risk/def.yml
version: 1
description: "How risky is this change to ship?"
model: opus
prompt: |
  Rate how risky this change is to ship.
  high: it touches sign-in, billing or a data migration.
  medium: it changes behavior a user can see.
  low: anything else.
  When two ratings fit, pick the higher.
outputs:
  risk: { type: ordinal, values: [low, medium, high] }
```

Aiko merges the folder so that it lands on the default branch.